**"Full access to the Admin API" sounds unlimited. What's the catch with `org:admin` federation tokens?**

The limits concern federation itself. An access token minted under a Workload Identity Federation rule with the `org:admin` scope can use the Admin API for organization members, invites, workspaces, API keys and the like. Two restrictions apply:

1. It can create or modify only federation rules scoped to `workspace:developer` or `workspace:inference`.
2. It cannot update a federation issuer that backs a rule with any other scope.

So this token can't create another `org:admin` rule or edit a `workspace:manage_tunnels` rule, and an issuer behind either kind of rule is off limits for updates. The rule that grants `org:admin` must also target a service account with `organization_role=admin`.